**Is there a beginner course for Claude Code, and how is it laid out?**

*I've never used Claude Code and would like something structured before I start poking around. Does Claude Academy have a course, and what's the rough shape of it?*

Claude Academy has a course called Claude Code 101, and it sorts its lessons into four parts. In order, they are "What is Claude Code?", "Your first prompt", "Daily workflows" and "Customizing Claude Code". The opening part introduces the tool and how it works, the second covers installation and a first prompt, the third turns to everyday routines such as context management and code review, and the fourth deals with customization through the CLAUDE.md file, subagents, Skills, MCP and hooks.